**Q: When exactly does the next batch of Claude API credits from my Max plan land? I assumed the first of the month.**

The refresh follows your billing cycle rather than the calendar. For Claude Max, Ultra, and Team plans, the included API credits arrive each billing cycle, shortly after your plan payment is processed. Annual plans work a little differently: their credits arrive monthly.

Expiry runs on the same schedule. Any unused credits expire at the end of the billing cycle, or at the end of each monthly period on an annual plan, and nothing rolls over. If you spend $70 of a Max plan's $100 USD, the remaining $30 isn't added to the next credit.